A parking-app team's Python setup job logs only "request failed" when it registers a bucket with Anthropic, and nobody can tell why. The job calls the Admin API to create an External Storage, Anthropic's record of a customer-owned bucket in Enterprise Frontier Safeguards (EFS, in beta):

```python
import anthropic

client = anthropic.Anthropic()

try:
    storage = client.beta.organization.external_storage.create(
        display_name="Parking app storage",
        provider_config={
            "type": "gcp",
            "project_number": "123456789012",
            "bucket_name": "parkfinder-claude-retention",
            "region": "us-east5",
        },
    )
except Exception as err:
    print(err)
```

The reason for a refusal is in the response body, at `error.details.error_code`. The Python SDK puts that entire body in the error's text, so printing the error reveals it. The TypeScript, C#, Go, Java, PHP and Ruby SDKs do the same.

Rust is the exception. Its error text leaves the body out, so a Rust program calls `error_code()` on the API error.